A tabletop campaign-journal app has a Python backend and a small shell script that begins by checking that a key variable is filled in. Its developer has just signed in through the browser. The backend answers normally, while the script stops and complains of a missing key.

Both results are expected. `ant auth login`, in Anthropic's `ant` CLI, stores an OAuth profile on disk. Later `ant` commands and SDK clients pick that profile up automatically, so a bare `Anthropic()` client with no arguments works. A script that reads `ANTHROPIC_API_KEY` directly gets nothing from the login.

Setting `ANTHROPIC_API_KEY` in the environment is the separate, API-key way to authenticate. The developer can move the script's calls to `ant` or an SDK client, or give the script a key. An exported key overrides profiles (from `ant` 2.17.0, all except one passed with `--profile`), and `ant auth status` shows which source won.